A developer maintains a decades-old codebase on a MacBook, and many of its files use legacy encodings. When Claude Code searched the repository with `git grep`, memory use climbed, so he began telling Claude to avoid that command altogether.

Claude Code 2.1.314 (October 30, 2026) targeted this problem. On macOS, it changed `git grep` in most commands that Claude runs to use the C locale. The purpose was to avoid a reported memory leak in macOS's regex library, which occurs on files that aren't valid UTF-8.

After confirming with `claude --version` that he has 2.1.314 or later, he can remove his instruction and let Claude search with `git grep` again. Two limits apply: the change is specific to macOS, and it covers most commands that Claude runs, not every one, so he still watches memory on unusual searches.